A technical writer owns the release-notes slash command for her team's Claude Code plugin. She wants it to notice by itself when a developer has finished a feature, without anyone messaging her.

Cross-Command Communication, a pattern in the advanced-workflows reference of the command-development skill (plugin-dev plugin, Anthropic's claude-plugins-official repository), lets commands signal each other through a marker file. The developer's "mark feature complete" command has `allowed-tools: Write` and creates `.claude/feature-complete.flag`. Other commands test whether that file exists. The release-notes template does it this way:

```markdown
---
description: Generate release notes
allowed-tools: Read, Bash(git:*)
---

if [ -f .claude/feature-complete.flag ]; then
  Feature ready for release notes
fi
```

The file's presence carries the message. In the template, the same flag also signals readiness to `/integration-test`, `/docs-generate` and `/release-notes`, so one marker serves several commands.